**Our search MCP server serves at `/v1/mcp` and sits behind an MCP tunnel deployed with Anthropic's Helm chart. What URL do I hand to Claude to test the whole path?**

Build it from three parts: `https://<route>.<your-tunnel-domain>/<path>`. The subdomain is a key from `gateway.config.routes` in your `values.yaml`, and the path is whatever the upstream server serves at. Given this route:

```yaml
gateway:
  config:
    routes:
      search: http://search-mcp.internal:8080
```

your test URL is `https://search.<your-tunnel-domain>/v1/mcp`. Use it in a Managed Agent session or a Messages API request, so that the check runs end to end from Anthropic's side.

With the sample `hello-mcp` server, routed as `echo: http://hello-mcp:9000`, the URL is `https://echo.<your-tunnel-domain>/mcp`. MCP tunnels on Claude Platform are in research preview.